Matching `*url.Error` with `errors.As` is how a program built on the Anthropic Go SDK recognizes that the SDK was unable to connect. Such a failure never takes the form of `*anthropic.Error`, since that type is reserved for errors coming from the Claude API. The `*url.Error` might in turn wrap a `*net.OpError`, though it isn't guaranteed to, so test for the inner type separately.

```go
var urlErr *url.Error
if errors.As(err, &urlErr) {
	println("connection failure:", urlErr.Error())
	var opErr *net.OpError
	if errors.As(err, &opErr) {
		println("network error:", opErr.Error())
	}
}
```